An auction house's appraisal tool logs the time from each Claude API response to the appraiser's next message, averages it, and uses that single number to choose a cache lifetime. Both the measurement and the averaging need changing.

The prompt cache's TTL, or time to live, should be judged against start-to-start gaps: from the start of one request to the start of the next. Generation time counts against the TTL, so the time spent writing a long valuation is part of the gap.

The decision should also rest on the distribution of gaps, not their mean. Rapid follow-ups mixed with multi-hour breaks can average to a value that few real gaps resemble. The 1-hour duration writes at 2x instead of 1.25x, pays only through the misses it prevents, and costs more than the default on gaps longer than an hour.